**When security work begins with agentic coding tools**

In traditional software development, security reviews come at the end. Anthropic holds that this timing does not suit agentic coding tools, which call for security-by-design thinking starting on the first day. On this view, an organization's success in adopting agentic coding rests on security as a foundation. Anthropic makes the case in its guide "Scaling agentic coding across your organization", in the chapter titled "Security first: protecting your codebase".